**`stop_reason` of `max_tokens` when Claude thinks**

A `stop_reason` of `max_tokens` in a Claude API response means that thinking and text, counted together, reached the limit set by the request's `max_tokens` parameter. Because the two share one limit, a value sized for the answer alone is often too small once Claude thinks about a hard request. The fix depends on the request: raise `max_tokens` if the reasoning was needed, or lower effort if it wasn't.

```json
"stop_reason": "max_tokens"
```